`/law-student:session` is the command that invokes the `session` skill of the law-student plugin in Anthropic's claude-for-legal repository. Its arguments follow this pattern:

```
<subject> <n> [--mbe | --essay | --flashcards]
```

The subject comes first, the number of questions second, and an optional flag selects the method. `Evidence 10` and `Contracts 5 --essay` are both valid examples. When the subject or the number is missing, the skill tells Claude to ask the student what subject and how many questions.